**My Claude desktop sidebar shows Plugins instead of Skills. What do Disable and Delete do there, and why is there no Remove on a skill my colleague sent me?**

On the **Plugins** page in the Claude apps, the menu depends on where the skill came from. While a skill that you created or uploaded is on, its menu offers **Disable**, which turns the skill off, and **Delete**, which deletes it. Deleting your own skill also takes it away from anyone you shared it with.

For a skill that someone shared directly with you, the menu shows **Disable** where **Remove** would otherwise be, as long as the skill is on. That explains what you see on your colleague's skill.